**Glossary: terms used with Claude subscriber API credits**

**Included credits.** Monthly credits for the Claude API that come with Claude Max, Ultra, and Team plans, discounted Team plans among them. They pay for building and running your own applications and agents, and they require no payment method on Claude Platform.

**Linked organization.** The Claude Console organization that a subscriber connects to the plan in order to claim the credits. The credits are delivered there.

**Covered products.** What the credits can pay for, all on the Claude Platform: the Claude API, Claude Managed Agents, the Claude Agent SDK, and the playground in the Claude Console.

**Excluded usage.** Claude Code, extra usage in the Claude apps, and any cloud platform. The cloud platform exclusion holds even when you use the Claude Console with that platform.

**Refresh.** The arrival of new credits. It happens once per billing cycle, shortly after the plan payment is processed. Annual plans receive their credits monthly.

**Expiry.** The point at which unused credits lapse: the end of each billing cycle, or each month on an annual plan. Nothing rolls over into the next period.

**Promotional credits.** The section of the Console's Billing page, at `platform.claude.com/spending/billing`, where the included credits are listed together with their amount and expiry date.

**Plan usage limits.** The limits your subscription sets on Claude and Claude Code. Receiving API credits leaves them exactly as they were.